**Questions and answers: the FHIR resource examples in Claude for Healthcare**

*Where are the examples, and what do they cover?*
They are in `references/resource-examples.md`, inside the `fhir-developer` skill of Anthropic's Claude for Healthcare plugin (GitHub repository anthropics/healthcare). The file has complete JSON for eight FHIR R4 resources: CapabilityStatement, Condition, Encounter, Medication, MedicationRequest, Observation (vital signs), OperationOutcome and Patient.

*Is the plugin validated for clinical use?*
No. It is experimental and is provided as-is for evaluation against test/sandbox systems.

*Which severity values does the file list for an OperationOutcome issue?*
OperationOutcome is the resource the file assigns to error responses, and four severities are given: `fatal`, `error`, `warning` and `information`.

*Which issue codes does it list?*
There are nine: `invalid`, `required`, `value`, `not-found`, `conflict`, `exception`, `processing`, `security` and `business-rule`.

*Can one OperationOutcome describe more than one problem?*
Yes. Each problem becomes its own entry in the `issue` array, with an `expression` array that names the element at fault. The sample has two entries with code `required`, one with `"expression": ["Observation.status"]` and the other with `"expression": ["Observation.code"]`.

*What does the `/metadata` endpoint return?*
It returns a CapabilityStatement. In the sample, `fhirVersion` is `4.0.1`, `kind` is `instance`, `format` is `["json"]`, and the `rest` entry has `mode` `server`.

*What does the sample server declare for Patient?*
It declares five interactions and three search parameters:

```json
"resource": [{
  "type": "Patient",
  "interaction": [{"code": "read"}, {"code": "create"}, {"code": "update"}, {"code": "delete"}, {"code": "search-type"}],
  "searchParam": [
    {"name": "name", "type": "string"},
    {"name": "identifier", "type": "token"},
    {"name": "birthdate", "type": "date"}
  ]
}]
```